Every connected WebSocket client in the email-agent demo (anthropics/claude-agent-sdk-demos) receives the notifications that listeners produce, not just one of them. Listeners are the demo's TypeScript scripts that run on email events. According to the Listeners specification, the server walks through the `this.clients` array and makes the same call for each entry:

```typescript
client.send(JSON.stringify(notification));
```

The notification object therefore travels as a JSON string. The method that holds this loop is `EmailSyncService.broadcastNotification`, which the `ListenersManager` reaches through its notification callback.